**Keeping contact details out of every deny reason**

At a podcast network, the developer's screening server pastes the help desk's address onto each refusal it returns, and changing the address means redeploying.

Claude Enterprise Inference hooks, which hold requests for an allow or deny verdict from the organization's AI security server, have a setting for this. On the Inference hooks settings page, **Custom blocked prompt message** takes up to 500 characters, typically who to contact or where to request an exception. The text is appended to the error an end user sees when the server denies a request or a file (file checks are in beta).

The user reads the server's per-request `deny_reason`, when present, then a blank line, then the custom text:

```
This prompt names an unreleased episode.

Ask the help desk in the studio-tools channel for an exception.
```